**Q: Linked git worktree + Claude Code sandbox + read block. Does git still work?**

Yes. The concern makes sense, because `permissions.blockReadsOutsideWorkingDirectories` denies sandboxed commands read access to your home directory and other roots holding user files when sandboxing is on. Claude Code makes an exception for this layout: if the session's working directory is a linked git worktree, sandboxed commands keep both read and write access to the repository's common `.git` directory. Git therefore continues to function in the worktree. The exception holds whether the session started in the linked worktree or Claude Code entered it partway through the session.